**Where does Anthropic's product-management plugin get customer feedback from? I've used Canny and Productboard at past jobs and wonder whether either one is supported.**

The product-management plugin in anthropics/knowledge-work-plugins has a user feedback category, and its files refer to it as `~~user feedback`, a placeholder for whichever feedback tool you connect. Intercom is the MCP server that the plugin includes for it. Both tools you mention are listed as other options, along with UserVoice, which makes three named alternatives: Productboard, Canny and UserVoice. They aren't included servers the way Intercom is, but the plugin's CONNECTORS.md says that any MCP server in a category works.